A backend developer's pull request has been waiting on a reviewer since last week. He wants Claude to keep after it from the team's Slack channel, but nobody has linked the channel to their repositories.

Claude Tag can follow a pull request until it closes, and this case depends on the code connection, such as GitHub. That connection lets Claude check pull request and review state. For project tracking in general it is optional: a status digest can be built from channel history and any connected trackers. Chasing code approvals is the exception, because those need the code connection.

The developer first posts `@Claude what can you access from this channel?`. If GitHub is missing, he asks an admin to add it, then posts his follow-up request.